**On GKE I was about to delete the whole `sandbox` object to stop a self-hosted Claude Managed Agents session. Is that the clean way?**

Don't. The `/workspace` volume is removed together with the `sandbox` object, so on GKE you delete the pod alone. Pause the session's agent, then run this with your session ID:

```bash
SANDBOX=$(kubectl -n cma get sandboxes \
  -l anthropic.com/session-id=sesn_local_011CZkZAtmR3yMPDzynEDxu7 \
  -o jsonpath='{.items[*].metadata.name}')
POD=$(kubectl -n cma get sandbox "${SANDBOX:?}" \
  -o jsonpath='{.metadata.annotations.agents\.x-k8s\.io/pod-name}')
kubectl -n cma delete pod "${POD:-${SANDBOX:?}}" --grace-period=1
```

The first command finds the sandbox by its `anthropic.com/session-id` label. A pod's name can differ from its sandbox's, so the second command reads the name from an annotation. The third deletes that pod with a grace period of 1, using the sandbox name when the annotation gave nothing.